**Can an Agent Skill add a missing library at run time on the Claude API?**

*My Skill's script needs a package. I planned to install it as step one, like in any setup script.*

That step won't work on the Claude API. Agent Skills there cannot install new packages during execution, and only the pre-installed, pre-configured dependencies are available. With the Messages API, Skills run in the container of the code execution tool, and that tool's documentation lists the packages you can use. Compare your script's imports with that list before uploading. If a dependency isn't on it, rework the script around packages that are. Skills on the Claude API also lack network access altogether.